# Questions Enterprise admins ask about Claude Tag and Slack Connect

A Slack Connect channel is one your Slack workspace shares with another company. The answers assume Claude Tag is turned on in it.

**Will Claude bring our workspace instructions into the shared channel?**
No. It follows the channel's own instructions, but those set on the workspace or on the **Slack** page under **Claude's access > Channels** are left behind. Connections and repositories inherited from those two places are also absent.

**Does the environment we chose for the scope apply?**
It doesn't. Sessions in a Slack Connect channel use the standard environment.

**Can Claude reply when nobody mentions it?**
That depends on who wrote the message. While the channel's **Respond automatically** setting is on, Claude receives your members' unmentioned messages and may answer some unprompted. An unmentioned message from the other company is only context for Claude, never a request, when it's posted outside the threads Claude is part of.

**How do we keep Claude for our staff only?**
On the Enterprise plan, an Owner turns on **Restrict to roles with Claude Tag access**, found on the **Advanced** tab at **Claude's access > Channels > Slack**. After that, a person from the other company who starts a conversation with `@Claude` receives a message visible only to them, and a request they make in an existing thread is declined.

**Does that toggle affect our own people?**
Yes. It applies in channels and in DMs, so a workspace member whose role doesn't grant **Claude Tag in Slack** loses access along with the other company.